# Worked example: protecting a curated store from agent deletions

Maya maintains a memory store of hand-edited product notes for Claude Managed Agents sessions in self-hosted sandboxes, where memory stores are in beta. Agents may add and revise notes, but she's unsure about letting them remove any.

Her current worker is the `ant` CLI, which always uses the default memory settings: syncs at least 15 seconds apart and deletions `"enabled"`. Both behaviors are `EnvironmentWorker` options, set wherever the worker is constructed (a webhook handler counts), so she moves to the Python SDK:

```python
import os
from anthropic import AsyncAnthropic
from anthropic.lib.environments import EnvironmentWorker

environment_key = os.environ["ANTHROPIC_ENVIRONMENT_KEY"]
environment_id = os.environ["ANTHROPIC_ENVIRONMENT_ID"]

# inside async def main():
async with AsyncAnthropic(auth_token=environment_key) as client:
    worker = EnvironmentWorker(
        client,
        environment_id=environment_id,
        environment_key=environment_key,
        workdir="/workspace",
        memory_sync_interval=10,
        memory_sync_deletions="log_only",
    )
```

She creates `/workspace` first, since it has to exist at startup. Her program then wraps `worker.run()` in `asyncio.create_task` and registers `task.cancel` as the handler for `SIGINT` and `SIGTERM`.

`memory_sync_deletions` accepts `"enabled"`, `"log_only"` or `"disabled"`. It governs one thing, which is whether local deletions propagate to the store, so the agents' additions still upload and store changes still download under any value. TypeScript names the option `memorySyncDeletions`. Go names it `MemorySyncDeletions`, with the constants `environments.MemorySyncDeletionsEnabled`, `environments.MemorySyncDeletionsLogOnly` and `environments.MemorySyncDeletionsDisabled`.

Maya starts with `"log_only"`, which applies the checks of enabled mode and merely logs the deletions it would have made. The log gives her two ways forward. If the listed removals look sensible, she can switch to `"enabled"`. If they include notes she wants to keep, `"disabled"` ensures that this worker never deletes anything from the store.